**Post-incident review: changes left behind after an outage**

*Background.* Our Claude Enterprise organization gives on-call responders extra room during incidents in two ways. The Spend Limits API raises the responder's spend cap when the incident opens, and only when the incident system confirms a live incident ID with that person assigned. For broader access, we keep a pre-provisioned incident-responders group whose custom role grants the extra permissions, and we add the member for the duration (Python SDK, beta namespace):

```python
import anthropic

client = anthropic.Anthropic()

member = client.beta.organization.rbac_groups.members.add(
    "rbac_group_01UvWxYzAbCdEfGhIjKlMn", user_id="user_01AbCdEfGh"
)

print(member.user_id, member.rbac_group_id)
```

*Finding 1: the group membership outlived the incident.* Our close handler reverted the spend cap and stopped there. The membership is half of the same rollback, so the handler must also send `DELETE /v1/organizations/rbac_groups/{rbac_group_id}/members/{user_id}`.

*Finding 2: the handler always deleted the override.* An override is a spend limit set on one member. Deleting it with `DELETE /v1/organizations/spend_limits/{spend_limit_id}` is the right rollback only for a member who had no override before the incident. This responder did have one, so the handler should have restored the limit recorded at the start.

*Why finding 2 mattered.* After a deletion, the member takes whatever the hierarchy supplies: a group, seat-tier or organization default. We had no default at any level, so the responder ended the night with an unlimited cap.

*Actions.* The handler now runs when the incident system marks the incident closed, chooses between restoring and deleting based on the recorded state, and removes the group membership in the same run.